`--plugin-dir` in Claude Code can point at a folder of plugins as of version 2.1.265. Each child folder inside it that contains a manifest is loaded. The set is not fixed at launch: when children are added to or removed from the folder while Claude Code is running, the change is picked up.